A company that wants AI-generated content checked against its established tone and positioning first needs that voice captured as guidelines that can be enforced. One plugin in the Claude marketplace on claude.com covers the whole path: finding the voice in existing documents and conversations, producing the guidelines, and validating content against the tone and positioning. The plugin is called Brand Voice.